**Backups capture everything, so a restore keeps our paused agents paused, correct? I'm asking about the database of a self-hosted Claude Managed Agents server.**

That isn't true for anything newer than the backup. A pause request made after the backup was taken is lost in the restore, and so is a forced stop made after that point. The affected agents can then work again.

Suppose the backup ran at 02:00 and you paused a misbehaving agent at 09:00. Restoring that backup drops the 09:00 pause, and the agent is free to work. Before a restore, note every pause and forced stop that is newer than the backup, and treat each of them as gone afterward.